A `0` written to `.env` to disable idle cleanup of `/workspace` files loses to a value exported in the terminal. Likewise, a base URL, API key or auth token in that terminal is handed by Compose to the self-hosted Claude Managed Agents server and used for model calls. Both problems are prevented before a Docker Compose redeploy of the old release by clearing the variables involved:

```bash
unset ANTHROPIC_BASE_URL ANTHROPIC_API_KEY ANTHROPIC_AUTH_TOKEN
unset CMA_SANDBOX_WORKSPACE_KEEP
```